**Q: I already have a JSON schema written out. I assumed the Anthropic Ruby SDK only takes its own model classes for structured outputs, so do I have to rewrite it?**

No rewrite is needed. Structured outputs constrain Claude's reply to a JSON schema, and the `output_config` parameter in the Anthropic Ruby SDK accepts the format in two forms:

```ruby
# 1. A class that inherits from Anthropic::BaseModel, passed directly
output_config: {format: MyModel}

# 2. A raw JSON schema
output_config: {format: {type: :json_schema, schema: {...}}}
```

Use the second form for your case, and put your existing schema where `{...}` stands. Both forms sit under the same `format` key. The class form suits code where you would rather declare the fields in Ruby than write the schema by hand.